**Is the secret gone once the credential is archived?**

Not necessarily, if you run Claude Managed Agents on your own server. The hosted service purges secrets when a vault or credential is archived, but on a self-hosted server the result depends on whether your secret manager keeps what it deletes. Until a time window ends, a deleted secret may still be brought back. That window is the recovery period in AWS Secrets Manager and Azure Key Vault.